Claude Fable 5.2 (`claude-fable-5-2`) and Claude Mythos 5.2 (`claude-mythos-5-2`) are models for demanding reasoning and long-horizon agentic work. As the executor in the beta advisor tool, meaning the model that performs the task and consults another model for guidance, each accepts just two advisors: `claude-mythos-5-2` and `claude-fable-5-2`. Pairing either executor with any other advisor makes the Claude API return a `400 invalid_request_error`.